**Q: My plugin has a folder full of hook scripts. I believe the plugin-dev linter can take them all in a single command. Correct?**

Correct. `hook-linter.sh`, one of the plugin-dev toolkit's hook-development utility scripts, checks Claude Code hook scripts for common issues and best-practice violations, and it accepts one script or several:

```bash
./hook-linter.sh <hook-script.sh> [hook-script2.sh ...]
```

The first script is required, and any further ones follow it on the same line. The README for these scripts, in the anthropics/claude-plugins-official repository, shows both forms, with a wildcard used to lint a whole folder at once:

```bash
# Lint single script
./hook-linter.sh ../examples/validate-write.sh

# Lint multiple scripts
./hook-linter.sh ../examples/*.sh
```